Ahead of its contact form, a university's campus Wi-Fi help desk added a do-it-yourself password reset and a setup wizard. Whatever students cannot fix there becomes a ticket that Claude routes to the right staff. The developer's routing metrics only see those tickets, so the problems solved earlier go uncounted.

The missing number is the self-service deflection rate. It is the percentage of potential tickets resolved through self-service options before they enter the routing system. Higher rates indicate effective pre-routing triage, meaning the sorting that happens before the router is involved. The criterion is useful whether or not a large language model does the routing.

The aim is a deflection rate of 20–30 percent, and top performers achieve 40 percent or higher. Of 1,000 potential tickets in a month, 200 to 300 solved by the reset tool and wizard would meet the target.